# Rewriting a support-ticket classifier for Claude Haiku 5.5, step by step

Suppose a classifier sorts tickets into billing, shipping or returns. On Claude Haiku 4.5 it sends this Messages API request with thinking off:

```json
{
  "model": "claude-haiku-4-5",
  "max_tokens": 16000,
  "temperature": 0,
  "messages": [
    { "role": "user", "content": "Classify this ticket: my parcel never arrived." },
    { "role": "assistant", "content": "Category:" }
  ]
}
```

**Step 1: delete the last message.** The `Category:` turn is a prefill, meaning a final assistant turn for the model to continue. Claude Haiku 4.5 allows it while thinking is off. Claude Haiku 5.5 answers it with a 400 error whether thinking is on or off, so the user turn has to come last.

**Step 2: replace what the prefill did.** It did two jobs here. It shaped the output format, and the substitute for that is structured outputs or, for classification, a tool with an enum field listing the three categories. It also suppressed any preamble, which is now handled by asking for a direct answer in the system prompt.

**Step 3: remove `temperature`.** Requests to Claude Haiku 5.5 leave out `temperature`, `top_p` and `top_k`. The behavior you want goes into the prompt.

**Step 4: decide whether to force the tool.** If `tool_choice` is `any` or names the classification tool, Claude Haiku 5.5 skips thinking and the response begins with the tool call. When ambiguous tickets deserve some reasoning first, send `tool_choice: {"type": "auto"}` and state in the prompt when the tool should be used.